**Worked example: one student's career plan across three requests to Claude**

A sophomore is interested in three jobs: Associate Product Manager at a music streaming company, Product Designer at a design collaboration platform and UX Researcher at a travel platform.

*First request.* She gives Claude her resume, her goals and links to the three postings. Claude measures the resume against each role and maps the skills she lacks, a timeline, people to contact and concrete next steps. The plan arrives as a Career Action Tracker, a forward-looking document meant to be reviewed weekly. It sets the three roles side by side in a gap analysis, schedules skill-building projects such as SQL for product analytics and a design system component, marks milestones for each semester, and adds a networking strategy, a learning roadmap and local resources.

*Second request.* A product manager from the streaming company agrees to a coffee chat. She writes:

> Research the company's product philosophy and competitive positioning, then create a prep sheet with questions to help me understand their challenges and the aspects of my background to highlight.

Claude does the research and produces the sheet, so her questions are informed and her experience is tied to what matters in that conversation.

*Third request.* Later she discovers UX writing, which combines her interests. She shares a posting and asks Claude to update the action plan to include this path. Claude analyzes the new posting and revises the existing plan, adapting its content to the added goal while leaving the structure in place.